Keeping Slack configuration in a repository, approving channels before Claude responds in them, making Claude act alike throughout a workspace, and switching Claude on or off for a single channel are all reasons to change Claude Tag settings. The choice of tool depends on the existing setup. Terraform users manage Claude Tag there, in place of direct calls to the Claude Tag API, which is in beta for Claude Enterprise organizations.